Step 7 in Hannah's narrative is the credit check, but step 7 in her flowchart is shipment, and her matrix refers to yet another numbering. She wrote the three documents on different days, and reconciling them takes the audit liaison an afternoon.

The fix in Claude Cowork is to ask for related outputs together. When one prompt names the process narrative, the risk and control matrix (the table mapping each risk to its control, owner and frequency) and the flowchart, the three stay consistent with each other, and a given step number means the same thing in every file. Hannah's request reads:

```
Write the process narrative in our standard format, build the risk and control matrix mapping each risk to its control, owner, and frequency, and draw the flowchart.
```

Claude writes all three back to her working folder.